A helpdesk lead at a publishing house is drafting a note for staff. The company has chosen which labeled Microsoft 365 content Claude should leave unread, and he needs to list where that choice takes effect.

Sensitivity label blocking, a public beta for Claude Enterprise plans announced on November 18, 2026, keeps Claude from reading the content of files and email that carry chosen Microsoft Purview sensitivity labels, on a best-effort basis. The block works in Claude's Microsoft 365 connector. It also works in Claude for Word, Excel, PowerPoint, and Outlook, with one condition: members must sign in with an account in the company's Claude organization. Third-party platform setups have their own settings. His note can name the connector and the four add-ins, tell staff which account to sign in with, and treat any third-party platform setup separately.